The `/claim-chart` skill in Anthropic's claude-for-legal repository uses a common intake for its patent and civil modes, covering side, jurisdiction or forum, phase, and any existing chart to load when `--review` is used. Side means asserting or defending; it flips the burden in civil mode and flips the infringement/invalidity framing in patent mode. Phase can be pre-filing, pleadings, discovery, MSJ (motion for summary judgment), trial prep or post-trial, and it changes the framing of the output while the chart stays the same.